A business development analyst at a biotech has a pile of research notes on twenty rival drugs and wonders how a report should group them so that a reader sees who competes with whom. The asset-comps workflow in the anthropics/life-sciences GitHub repository handles this in Phase 3, its synthesis phase, which turns research findings into a competitive map for one drug, called the subject asset.

The grouping is chosen by how the disease is treated. There are three frameworks: by line of therapy, by patient segment, or by mechanism class. Claude is told to read the findings first, then determine the framework from the indication, and only then write the map. If the analyst's drug treats a chronic disease with escalating treatment, the map follows lines of therapy; a biomarker-driven cancer calls for segments, and a rare disease with several approaches calls for mechanism classes.